**Q: How can I cut off the commentary that shows up after Claude's JSON?**

Use a stop sequence. The Claude Cookbook recipe "Prompting Claude for JSON mode" (March 3, 2024) names it as the technique for getting rid of text that would come after the JSON. The recipe ran on the legacy `claude-haiku-4-5`, yet stop sequences work on every model, including Claude Opus 5.5, Claude Sonnet 5.5, Claude Fable 5.1 and Claude Haiku 5.5.

Text before the JSON is a separate matter. The recipe removes a preamble with prefill, a partial assistant message, which only Claude Haiku 4.5 accepts; string parsing can also slice the JSON out of surrounding text. If the output must match a JSON schema, current models offer structured outputs through `output_config.format`.